**Q: Writing a type definition for the advisor tool's output in Claude's API. How many variants?**

Three. In a beta Claude Messages API response (`POST /v1/messages`), the advisor tool's outcome is an `advisor_tool_result` content block with a `tool_use_id` string and a `content` field. The `type` inside `content` tells you which variant you have. An `advisor_result` has `text` and `stop_reason`. An `advisor_redacted_result` has `encrypted_content` and `stop_reason`, with no `text`. An `advisor_tool_result_error` has `error_code`. With placeholder strings:

```json
[
  {"type": "advisor_result", "text": "...", "stop_reason": null},
  {"type": "advisor_redacted_result", "encrypted_content": "...", "stop_reason": null},
  {"type": "advisor_tool_result_error", "error_code": "overloaded"}
]
```

The array is only there to list the variants; an actual block's `content` is one of these objects.